**Q: How should I decide what one Claude Cowork plugin covers?**

Draw the boundary around workflows. A Claude Cowork plugin, which packages skills (individual playbooks) with the connectors and subagents they need, comes in two shapes: a multi-step process that runs end to end, or a collection of a team's most-used, independent skills. In both cases it is a package built around workflows. "Renewal prep for our customer success team" describes a plugin. So does "equity research for our fund", and so does "the monthly board cycle for the CFO's office". Each phrase names a piece of work and the group that does it.